Converting a workspace to the beta workspace resource type has its own procedure in the Anthropic Terraform provider. The steps for going from `anthropic_workspace` to `anthropic_beta_workspace` are on the Terraform Registry reference page for `anthropic_beta_workspace`. A `moved` block is no shortcut, since it can change an address but not a resource type. Try it across two types and the plan halts with `Unable to Move Resource State`.